**Problem set with solutions: token arithmetic for Claude Opus 4.8**

MTok means one million tokens. Claude Opus 4.8 has a base price of $5 / MTok for input and $25 / MTok for output.

**Problem 1.** A 400,000-token product catalog is written to the prompt cache once. What does that cost at each cache duration?

*Solution.* A 5-minute write is $6.25 / MTok, so 0.4 × $6.25 = $2.50. A 1-hour write is $10 / MTok, which gives $4.00. Both exceed the $2.00 that the catalog costs as ordinary input.

**Problem 2.** The cached catalog is read 20 times. What do the reads cost?

*Solution.* That is 8 MTok at $0.50 / MTok, or $4.00. The rate is 10% of base input on this model only by its own price list: Claude Opus 5.6, Opus 5.5, Sonnet 5.6 and Sonnet 5.5 use 5%, and Claude Fable 5.2, Fable 5.1, Mythos 5.2 and Mythos 5.1 use 2.5%.

**Problem 3.** An uncached job uses 6 MTok of input and 2 MTok of output, and one response needs 200K tokens. Which API fits, and what is the bill?

*Solution.* The synchronous Messages API stops at 128K output tokens. The Message Batches API allows 300K as a beta with the `output-300k-2026-03-24` header. The $80 base cost ($30 + $50) is halved to $40 by the 50% batch discount.

**Problem 4.** Assume the same token totals, with short responses, at base prices on two cheaper models.

*Solution.* Claude Sonnet 5.6 at $2 / $10 comes to $32. Claude Haiku 5.5 starts from $0.10 / $0.50, so $1.60 is a lower bound. Both share the 1M-token context and 128K max output of Claude Opus 4.8.